A developer may want fewer people to abandon sign-up, or may want a single account to work on both a connector in Claude and a website. Letting new users reuse their Claude account removes the step of making a separate login, and that one account serves both places. The approach also brings in new users, who can sign up without leaving Claude when they add a connector with a Verified listing. Sign in with Claude, a beta Claude Platform feature, is the way to offer this.